Two of the three trace exports for a hotel concierge bot show a bad status on the settings page, each with a different word. The developer is about to search the collector's logs for an explanation.

The Claude Console already holds it. Each OpenTelemetry destination, which is an endpoint that receives spans from the Claude API, has a state in the **Delivery** column, and the detail appears on hover. **Failing** means the most recent delivery failed; hovering over the word reveals the last error, such as a timeout or an HTTP status. **Disabled** means the destination receives no spans; hovering over it gives the reason. The API disables a destination after a `3xx` redirect or after 24 hours in which all deliveries fail. The state can lag by up to a minute, and a re-enabled destination can keep showing **Failing** with the old error until its next delivery.